The `Authorization` header is where Anthropic's example request for `GET /v1/compliance/groups/{group_id}` (Get Compliance Group, in the Claude API) places its credential. The header value is the word `Bearer` followed by a compliance API key read from the `ANTHROPIC_COMPLIANCE_API_KEY` environment variable. The example does not send `x-api-key`, a header that this endpoint lists as optional.

```bash
-H "Authorization: Bearer $ANTHROPIC_COMPLIANCE_API_KEY"
```